**Q: If I put Claude Code sessions behind the self-hosted Agent Proxy, they never see our tokens, so I can save broad ones, right?**

No, keep them narrow. The self-hosted Agent Proxy (public beta) checks each session request with Anthropic before forwarding it. When Anthropic allows the request, the proxy adds the credential your organization saved for that host. That lets sessions use your internal APIs and tools without being given the services' credentials.

Two exposures remain. Sessions can use whatever a saved credential can reach, so a broad token gives them broad reach even though they don't hold it. And if a service repeats the credential in its response, the session can read it there. Save narrowly scoped, short-lived tokens.